**Q: I administer Claude Desktop on a third-party (3P) deployment. Can I keep Code sessions from reading files all over a developer's disk, and confine them to the project folders?**

Use `blockReadsOutsideWorkingDirectories`, a setting that Claude Desktop v1.46388.1 (2026-09-04) added for third-party (3P) deployments. It restricts Code sessions to reading files in two places: the session folder and the folders in `allowedWorkspaceFolders`.

The setting has two effects. Claude's file tools refuse reads anywhere else, and sandboxed shell commands lose access to the home directory. Consider the second effect before turning it on, since a sandboxed command that reads something from the user's home directory will no longer be able to reach it.